**Questions and answers: people, data and administration in the Livestorm plugin for Claude**

*What kinds of task does the Livestorm listing illustrate?*
The listing in the Claude marketplace gives an example prompt under each of five headings: Event & Session Management, Attendee Registration, Engagement & Lead Scoring, Event Impact Analysis and Team Management.

*Can Claude work with a webinar that is already over?*
According to the listing, yes. The plugin can pull attendance, chat and contact data from sessions that already ran, so that the user can measure event impact and feed the data into their workflows.

*Which listed tools retrieve people and chat?*
Two tools name people without further scope: `livestorm_get_person` and `livestorm_list_people`. Two add an event to the name: `livestorm_get_event_person` and `livestorm_list_event_people`. One adds a session: `livestorm_get_session_person`. Chat has a single listed tool, `livestorm_list_chat_messages`.

*Which tools handle registration and tags?*
The listing includes `livestorm_bulk_register_people` for registering people in bulk and `livestorm_assign_tag` for assigning a tag.

*Are users the same as people in the tool names?*
The names keep them apart. Users have three tools of their own, `livestorm_create_user`, `livestorm_delete_user` and `livestorm_get_current_user`, and the organization has `livestorm_get_organization`.

*What is listed for webhooks and jobs?*
Webhooks have a create tool and a delete tool, `livestorm_create_webhook` and `livestorm_delete_webhook`. Jobs have two retrieval tools, `livestorm_get_job` and `livestorm_list_job_tasks`. The listing gives these tools by name only, without parameters or descriptions.